**Handover letter to the next Keycloak administrator**

You are taking over the realm that accepts workload authorization grants signed by our self-hosted Claude Managed Agents deployment. These are the settings that you will touch, with what each test must write to the session's deployment log.

Roles come first. Each scope of the MCP server has a realm role, and each agent's user holds the roles of that agent's scopes. After any change to roles, repeat the role removal test with a test agent's user that has every role. Remove just one role, have the agent call a tool that needs it, look for `did not accept`, and restore the role. Do that for each role in turn, and delete the test user afterward.

On the deployment's client, the **Advanced** tab has a **Custom audience mapping** that points to the realm's issuer URL. When you alter that value as a test, the log's `answer` must be `invalid_grant`.

The client profile has a `jwt-claim-enforcer` executor that limits the `platform` claim to `managed_agents`. Its test swaps the claim name for one that grants don't have, such as `platform_test`, and the `answer` must be `invalid_request`. Both of these tests can stop any agent, so run them while no agent works.

Stay in contact with the operator about upgrades. A grant's `sub` is the deployment's issuer URL with `wimse` in place of `https`, followed by `/issuers/default/agent/` and the agent ID, with a tenant ID in place of `default` if the operator gives one. Should `sub` change, grants fail until you update the users' **Identity provider links**. Should `platform` change, they fail until you update the profile. Have the operator tell you about either change before upgrading.